The path `rbac_groups/{rbac_group_id}` in the beta Claude Code Managed Settings API addresses the Claude Code managed settings of a single RBAC Group, identified by `rbac_group_id`.

```
GET  /v1/organizations/claude_code/managed_settings/rbac_groups/{rbac_group_id}
POST /v1/organizations/claude_code/managed_settings/rbac_groups/{rbac_group_id}
```

A `GET` retrieves that group's settings. A `POST` creates the settings or replaces them, so the same method serves both the first write and later ones.